**Q: Code Mode seemed quicker after I updated to Claude Code 2.1.328, and I can suddenly see what scripts are doing. What did that release improve?**

A: Several things. In auto and bypass-permissions modes, Claude Code 2.1.328 sped up Code Mode by removing a 0.75 second pause that came after most scripts. It also shortened tool descriptions, so Code Mode uses fewer tokens.

The visibility you noticed is new as well: Code Mode shows the command a script is running, along with its output, while it runs. Editing became more forgiving too, because an edit that changes nothing no longer stops a script.